**`AnthropicVertex` with `region="us"` in Python**

`AnthropicVertex` is the Python SDK client for Claude Models on Google Cloud (Google managed). Creating it with `region="us"` selects the US multi-region endpoint, which sends requests to any region in the United States. The `project_id` argument takes your Google Cloud project ID.

```python
from anthropic import AnthropicVertex

client = AnthropicVertex(project_id="MY_PROJECT_ID", region="us")
```

Changing the value to `region="eu"` selects the European Union multi-region endpoint.